**`agentpolicy collect-audit`**

`agentpolicy collect-audit` is the audit collector of the openshell-policy quickstart in anthropics/claude-quickstarts. It follows the NVIDIA OpenShell gateway's `WatchSandbox` stream for every sandbox labelled `app=openshell-policy` and keeps the allowed decisions as usage records. Each record is tagged, in OCSF's `unmapped` object, with its Claude Managed Agents session and its profile (the kind of agent), and is then appended to:

```
state/ocsf/<profile>/<session>-gateway.jsonl
```

The collector also saves a resume cursor for each stream, so after a restart it continues from where it stopped.